**Tests finished while Claude was calling other tools. Separate request for that result?**

*I'm handling a quick tool call on the Claude Messages API and notice that my async test run completed in the meantime. Do I hold its result until Claude calls `wait`?*

Neither a separate request nor a delay is needed. Anthropic's example Python async tool loop attaches any late results that are ready to the same message in which it answers tool calls. A late result is the second `tool_result` that you send for a call you first answered with `status: "running"`.

So one `user` message holds the quick tool's result and the finished test run's result, each with its own `tool_use_id`. Claude sees both in that request.